**Questions about a Claude API 429 that never clears**

*My requests to the Claude API return 429 no matter how long I wait. Why?*

Not every 429 comes from sending too fast. Each usage tier has a monthly spend cap, and an organization that reaches it receives 429 responses as well. Retrying such a request fails until access resumes.

*How can I tell from the headers?*

Look for `retry-after`, which states how many seconds to wait before trying again. A spend-cap 429 comes without it.

*Is there something more explicit than a missing header?*

On the Messages API, yes. The error body has `error.details.error_code` set to `enforced_spend_limit_reached`. This plain Python helper checks a response body that has already been parsed from JSON:

```python
def hit_spend_cap(body: dict) -> bool:
    details = body.get("error", {}).get("details") or {}
    return details.get("error_code") == "enforced_spend_limit_reached"
```

*Doesn't the SDK handle 429s for me?*

The Anthropic SDKs do retry 429 and 5xx errors automatically, with exponential backoff and `max_retries=2` by default. That helps with a 429 caused by a per-minute rate limit. It cannot clear one caused by the monthly spend cap.

*Would a higher retry count help?*

Not for this cause. Extra attempts fail in the same way as the first until access resumes. When `hit_spend_cap` returns `True`, stop resending the request and report the spend cap as the reason for the failure, so that nobody spends time tuning request rates.